**Got a 404 while delivering an async tool result. I thought these failures were always 400s?**

Most are, but message threads add another possibility. When you use async tools on a message thread in the Claude Messages API, a request that sends a result for a call can get a 404 error, `thread_not_found`. This comes on top of the async tool errors that are 400 `invalid_request_error` responses, such as the one for a missing wait tool entry in `tools`.

If your app sends results on a thread, have its error handling expect both statuses: 400 with `invalid_request_error`, and 404 with `thread_not_found`.